**Fallbacks in C# when a provider has no server-side support**

Not every API provider supports server-side fallbacks. For applications that reach Claude through such a provider, the Anthropic C# SDK introduced client-side fallbacks middleware on 2026-06-09. Server-side fallbacks on refusal shipped that day as well, alongside SDK support for two models, `claude-fable-5` and `claude-mythos-5`. The version number that carried all of these changes was 12.28.0.